**Q: I'm writing the backend for our Claude Desktop bootstrap endpoint. What request will I receive, and what happens if I send back a key with a typo?**

At launch, Claude Desktop authenticates and sends `GET <bootstrapUrl>`, where `bootstrapUrl` is the address set in your managed configuration. The request carries `Authorization: Bearer <token>`, or the request headers you configured instead.

After validating and authorizing the caller, your server returns a JSON object. Its keys are the same managed-configuration key names listed in the configuration reference. The app checks each key against the response schema, drops whatever it doesn't recognize, and applies the remainder as the effective configuration. A misspelled key name would be unrecognized, so it gets dropped and that setting isn't applied.